**Cloud admin here. I assumed our existing Vertex AI roles were the ones that govern Claude Models on Google Cloud (Anthropic managed). Is that right?**

No, the two platforms use different roles. Access to Claude Models on Google Cloud (Anthropic managed) is controlled through Google Cloud IAM (Google's access control system) with three Claude-specific roles:

- `roles/claude.admin`
- `roles/claude.user`
- `roles/claude.viewer`

Vertex AI, which Google operates and where Claude is now called "Claude Models on Google Cloud (Google managed)", relies on Google's own roles for Vertex AI. The role names also work as a clue when you audit a project: bindings to these three `roles/claude.` roles indicate the Anthropic-operated offering, while Google's Vertex AI roles indicate the Google-operated one.